**Since this morning, calls we bill to one client are being refused. All that happened is they approved an extra scope and our token step got a server error. Are those related?**

Quite possibly. In Linked billing (beta on the Claude API), a code exchange that changes scopes ends the earlier connection between the client's Claude organization and your user profile, then creates a new one. If that exchange fails with a 5xx response, the earlier connection might already have ended, and requests billed to the client are refused until a new exchange succeeds. Recover in this order:

1. Have the client approve once more, using the new scopes.
2. Should that exchange return `invalid_grant`, unlink the client and have them link again.

Store the connection ID and OAuth tokens that the successful exchange returns.